**Uninstalling the `claude-code` package with apt or dnf**

The `claude-code` package installed through apt or dnf is uninstalled in two parts: Claude Code's package is removed first, then its repository configuration. With apt, the configuration consists of a sources list file and a keyring file:

```bash
sudo apt remove claude-code
sudo rm /etc/apt/sources.list.d/claude-code.list /etc/apt/keyrings/claude-code.asc
```

With dnf, it is a single `.repo` file:

```bash
sudo dnf remove claude-code
sudo rm /etc/yum.repos.d/claude-code.repo
```